At a grain cooperative, an agent on Claude Managed Agents writes weekly crop-market briefs for members. The developer wants a single helper that answers one question whenever the agent stops: was this request declined?

A refusal ends the turn, the session goes idle, and the `session.status_idle` event reports it. Two fields can carry the signal: `stop_reason.type` and `stop_details.type`. The helper should test both and count the turn as refused when either one equals `refusal`, since either can be the only sign. Because `stop_details` is `null` on every turn that wasn't refused, the helper guards against that value before reading `type`.

```python
def was_refused(stop_reason, stop_details):
    if stop_reason and stop_reason.get("type") == "refusal":
        return True
    if stop_details and stop_details.get("type") == "refusal":
        return True
    return False
```

This Python function takes the two values as parsed JSON.